# Claude for Teachers: individual accounts and district organizations

Claude for Teachers is Anthropic's offering for verified US K-12 educators, and it is free through July 30, 2028. An educator can get it in two ways. A teacher can sign up individually, or a school or district can set up one organization for everyone. The free period applies to both routes.

The organization route is an administrator's job. An authorized administrator, such as a district technology leader or a member of the school's IT staff, sets up a free Claude Enterprise organization for the teachers. US K-12 schools and districts qualify. The person who applies has to meet two conditions: they must be authorized to set up technology for the school or district, and they must apply with a school or district email address.

Two teaching resources come with the organization alongside the Enterprise product. One is the K-12 teaching plugin. The other is the Learning Commons connector, which provides:

- state standards
- the underlying learning components and progressions
- high-quality curricula

Admins choose which features, models, and connectors are enabled for their staff, so the organization's admins decide whether teachers can use Learning Commons.

The audience is limited to educators. Claude for Teachers is not for students, and student accounts aren't part of the offering. A district that sets up a Claude for Teachers organization is therefore planning accounts for its school staff only.